A 3D studio's assistant lets artists start render jobs on a render farm. An artist cancels, the backend marks the tool call as failed in the chat, and an hour later the farm is still rendering frames.

Marking the call was only half the job. The render is an async tool call on the Claude Messages API, where the application answers with a `running` result and reports the outcome later. The application runs the work and keeps track of the running calls, while the API reads a call's state only from the conversation. A `tool_result` with status `failed` tells Claude that the call has ended, and that is its entire effect. It doesn't stop the work itself. The studio's cancel handler needs two steps: stop the render job through its own code, and add the `failed` result to `messages` so that Claude doesn't wait for it.